**Reviewing a FHIR server before handoff. Which response headers and metadata fields should I check for?**

The implementation checklist in the fhir-developer skill, part of Anthropic's Claude for Healthcare plugin, has four items on headers and metadata:

1. Every response sets `Content-Type: application/fhir+json`.
2. Resources come back with `meta.versionId` and `meta.lastUpdated`.
3. A create returns a `Location` header such as `/Patient/{id}`, with 201 Created.
4. An `ETag` header is returned in the form `W/"{versionId}"`.

The skill also lists two of these among its common mistakes: forgetting the Content-Type header and leaving out the Location header on create. The plugin is experimental and is provided as-is for evaluation against test or sandbox systems.